**Q: We used to prefill `Here is the requested summary:\n` so Claude would skip its intro sentence. What now?**

On Claude 4.6 and later models and Claude Mythos Preview, a prefill (a partial assistant message for Claude to continue) on the last assistant turn returns a 400 error. Give the instruction directly in the system prompt instead:

```text
Respond directly without preamble. Do not start with phrases like 'Here is...', 'Based on...', etc.
```

Three other routes are available: tell Claude to put its output inside XML tags, use structured outputs (the feature that makes responses follow a given schema), or use tool calling. Should an introductory line still appear now and then, remove it in your own post-processing.